A staff accountant at a retail chain sees that an expense line jumped and wonders where Claude would look to find the reason. She doesn't want an explanation guessed from the totals alone.

The variance-commentary skill, part of the month-end-closer plugin in Anthropic's anthropics/financial-services repository, tells Claude to source the driver, the one-sentence reason for a movement, by examining the activity behind the line. It does so through the internal-gl MCP, the data connection the skill names for this lookup. The skill lists four kinds of activity to examine:

- journal-source breakdown
- vendor mix
- headcount delta
- volume × rate

The driver must explain the movement from underlying activity, so the evidence comes from this detail. If the data doesn't make the cause clear, the skill tells Claude to write "driver unclear — flag for controller" instead of inventing one.